Wen is a developer at a subscription software company who spends the day at a command line. The finance lead keeps asking for sales and payment figures, and Wen would like to look them up without leaving the terminal.

The Claude marketplace listing for the Windsor.ai Ads and Marketing Data plugin describes this use. It says the plugin connects Claude Code to "325+ business data sources via Windsor.ai." Users can query marketing, sales, CRM (customer relationship management), ecommerce, finance and analytics data directly from the terminal. The named sources are Google Ads, Meta, HubSpot, Salesforce, Shopify and Stripe, along with hundreds more. The same listing elsewhere refers to Windsor.ai's 350+ sources, so both counts appear on it.

Wen's company uses Salesforce and Stripe. With the plugin from https://claude.com/marketplace/plugins/windsor-ai installed, Wen can query both from Claude Code.